# Troubleshooting: tracing a Claude.ai chat through the Compliance API

**Situation.** A member reports trouble with a Claude.ai chat conversation, and an administrator wants to see what the activity feed at `GET /v1/compliance/activities` holds about it. Chat activities identify the conversation by `claude_chat_id`, a tagged ID such as "claude_chat_01HX...".

**"I can't open this chat."** Look for `claude_chat_access_failed` (`ClaudeChatAccessFailed`). The feed writes it when a user was denied access to a conversation, and its `claude_chat_id` (for example "claude_chat_01Ab...") names that conversation.

```
GET /v1/compliance/activities?activity_types[]=claude_chat_access_failed
```

**"The chat is gone."** Check for `claude_chat_deleted` (`ClaudeChatDeleted`), which records that the conversation was deleted. If it belonged to a project, the optional `claude_project_id` identifies that project.

**"I tried to delete it, but it didn't work."** A deletion request that failed has its own type, `claude_chat_deletion_failed` (`ClaudeChatDeletionFailed`). A filter that includes only `claude_chat_deleted` will not return these failures.

**"Which project was it started in?"** The `claude_chat_created` activity (`ClaudeChatCreated`) records that a user created a chat. Alongside `claude_chat_id` it may carry `claude_project_id`, such as "claude_proj_01HX...", for the project the chat was created in. That field is optional, because a chat need not be created in a project.

**"The activity isn't in the results."** A page can hold fewer than `limit` activities while `has_more` is `true`, so paging should continue until `has_more` is `false`. The `activity_types[]` filter also cannot be combined with `exclude_activity_types[]`.